`AnalyticsPluginChatCoworkUnifiedMetrics` is an object in the Claude organization Analytics API. It records a plugin's use in Cowork sessions, under one condition: the activity was recorded while members had Chat and Cowork unified turned on. It is one of the API's plugin metrics objects, alongside `AnalyticsPluginClaudeCodeMetrics` for Claude Code activity and `AnalyticsPluginCoworkMetrics` for Cowork activity.